A car rental company has a PHP booking site and a C# fleet service, and both consume events from the same agent. A shared cheat sheet lists `stop_reason` and `workflow_run_id`, and neither team finds those names in its SDK.

Event field names in Claude Managed Agents (beta) vary by SDK language:

| Field | Java | PHP | C# and Go |
| --- | --- | --- | --- |
| `stop_reason` | `stopReason` | `stopReason` | `StopReason` |
| `retry_status` | `retryStatus` | `retryStatus` | `RetryStatus` |
| `evaluated_permission` | `evaluatedPermission` | `evaluatedPermission` | `EvaluatedPermission` |
| `workflow_run_id` | `workflowRunId` | `workflowRunID` | `WorkflowRunID` |

The PHP team reads `stopReason` on `session.status_idle`, while the C# team reads `StopReason`. The last row is the easiest to get wrong: Java and PHP agree on the first three fields, but Java ends the run ID in `Id` and PHP ends it in `ID`.